**Q: We keep our components in Figma and our guidelines in a wiki. What changes for the design-system skill in Anthropic's Design plugin once those are hooked up?**

Each connection adds two instructions. When a design tool connector is available, the design-system skill tells Claude to audit components directly in Figma, checking naming, variants and token usage. It also tells Claude to pull component properties and layer structure for documentation.

With a knowledge base connected, the skill directs Claude to search for existing component documentation and usage guidelines, and to publish updated documentation to your wiki. These steps depend on the connector being present. According to the Design plugin's README, all its commands also work standalone, where you describe your design or paste screenshots.